Claude Desktop v6.28899.2, dated 2026-11-19, shipped with Claude Code 2.1.328 as its bundled version. For administrators of SSH hosts, it listed SSH helper version `e7672c0ae0f00f48e6a334d0647132f6490a5f6c` and two SSH host launcher contracts: 1 for sessions and 2 for plugin commands. The next day's release, v6.28899.6 (2026-11-20), carried the same helper version and the same two contract numbers, although its bundled Claude Code version moved to 2.1.330.